Ample Computer lets Claude read two kinds of logs for hosted projects: build logs and app logs. The plugin's Claude marketplace listing also describes what happens after a failed deploy. In that case Ample Computer tells Claude three things: what went wrong, who needs to fix it and how to fix it.